**Q: What is "Citations" on the Anthropic API?**

Citations is an API feature that Anthropic announced on June 23, 2025. It lets Claude ground its answers in source documents: when Claude generates a response, it gives detailed references to the exact sentences and passages that it used. Anthropic's stated aim is output that is more verifiable and trustworthy, because a reader can trace a statement back to the text behind it. The announcement, titled "Introducing Citations on the Anthropic API," listed the feature as available for the new Claude 3.5 Sonnet and Claude 3.5 Haiku.